In the Anthropic Python SDK, the major version number does more than label a release of the `anthropic` package: it also fixes the Claude API version of your requests. Those requests use whichever API version was current at the time that major version was released. The timing that matters is the release of the major version, not the day you installed the package or sent the request. Release 2.0.0 illustrates the link, as the first one to use API version `2026-10-21`.